Moving an app between Claude models can change which retry design is possible. If the design has the API itself retry a classifier-refused request within a single call (server-side fallback, in beta), one model can't use it. That model needs either the SDK's client-side fallback, also in beta, or custom retry code. Its refusals provide no fallback credit to offset a second cache write, either. The model with these limits is Claude Haiku 5.5.